**Q: Vercel publishes skills for outside developers, but I figure it doesn't really use them in-house. Am I wrong?**

Yes, Vercel relies on skills internally too. Andrew Qu, its Chief of Software, said that much of the company's focus on working faster, making agents perform better and getting people up to speed sooner came to center on skills. Internal know-how became skills: how to do a migration, how to debug an on-call issue, how to match the design system. Vercel checks these into mini repos dedicated to internal agent skills. On the payoff, Qu marked his claim as anecdotal: "Anecdotally, it makes us move a lot faster."